**`login_notice` in the Claude apps gateway**

`login_notice` is an optional setting for the Claude apps gateway, added in Claude Code 2.1.319. It holds a message defined by the gateway's operator. That message is shown in two places: on the gateway's browser verification page and on Claude Code's sign-in screen.